**Lab exercise: auditing an agent framework for Claude's prefix check**

**Background.** An agent framework builds Claude API requests for its users and relays the responses. Claude models with preserved thinking, such as Claude Opus 5.6 and Claude Haiku 5.5, run a prefix check: if the system prompt, tools or an earlier message has changed, later thinking can be invalid and the request can get a 400 error.

**Step 1: make failures visible.** Set `prefix_mismatch_behavior` to `"error"` for the whole audit. This value returns the error on every model with preserved thinking, which suits a hunt for rewrites that alter history.

**Step 2: attach a file that changes.** Have the framework send a status report by URL, overwrite the report at that address, and continue the conversation. The API compares fetched bytes, and they now differ from the first fetch. *Expected finding:* for content that can change, the framework should use a `file_id` or base64, beginning with the very first request.

**Step 3: compare responses.** Put the raw API response beside the object that the framework gives its user. When the API returns an `input_transformations` array, the user should receive it too. Record its absence as a defect.

**Step 4: look for quiet repairs.** Find any handler that catches the prefix-check error, fixes the request and retries. Check whether it tells the user. *Expected finding:* a framework that recovers should state that it did so, because the user's history still carries the change that caused the failure.

**Report.** List each defect with the step that exposed it and the model that was used.